Two of the cloud offerings that the beta Anthropic Terraform provider can reach have Amazon names, and they are easy to mix up. Claude Platform on AWS is selected with `"aws"`, while Claude Managed Agents on Amazon Bedrock is selected with `"bedrock"`. The third offering, Claude Models on Google Cloud (Anthropic managed), uses `"google_cloud"`. Whichever string applies goes into the provider block's `platform` argument, as in `platform = "bedrock"`.